**Q: On Claude Haiku 5.5 I already append the user's mid-task comments next to the tool results. My app also emits its own reminders. Can I just concatenate them into that same text block to keep things tidy?**

No. An application notice and the user's words should never share a block. On Claude Haiku 5.5 and Claude Sonnet 5.5, the user's words belong in a `text` block after the last `tool_result` in the `user` message. Your application's notices go in a `role: "system"` message placed after that `user` message in the Messages API `messages` array:

```json
[
  {
    "role": "user",
    "content": [
      { "type": "tool_result", "tool_use_id": "toolu_01", "content": "12 passed, 0 failed" },
      { "type": "text", "text": "Also update the changelog before you finish." }
    ]
  },
  { "role": "system", "content": "The remaining token budget is now 20,000 tokens." }
]
```